A spreadsheet sits beside the code for a car-repair advice app. In it, the developer is trying to guess how many tokens of reasoning each kind of question deserves: few for wiper sizes, many for an intermittent stall. New question types keep breaking the scheme.

Adaptive thinking on the Claude API removes the need for that spreadsheet. It is the setting to use when Claude should control when and how much to think:

```
thinking: {type: "adaptive"}
```

Claude then determines the thinking depth for each request, so no token budget is left for the developer to tune. The wiper question and the stalling question go out with the same setting. If the developer still wants to shift the balance between thoroughness and token efficiency, the separate effort parameter, `output_config: {effort: ...}`, does that.